Priya runs platform operations at a freight company. She has just put a gateway in front of the internal shipment API so that Claude can reach it from Slack, and nothing gets through. Every request returns 401 or 403, even the test token that the console sends for the **Control subject**, a reserved agent used by the connection check.

In Claude Tag's federated agent access, rejection of every token means that one of the gateway's standard checks has the wrong value: audience, issuer, signing keys, time, or subject. The quickest route to the cause is the gateway's own log entry for the failing check. If her gateway logs nothing, Priya works through all five checks. She compares each configured value with the values that the **Connect a gateway** dialog shows before an address is entered.